A language learner taps a button on his iPhone Home Screen to get a new Portuguese phrase from Claude. On a long train ride he keeps tapping until the tile says "Daily limit reached."

The tile is a custom widget in Claude for iOS, in beta on the Pro, Max, and Ultra plans. Each widget can ask Claude 30 times a day on each device, and after that it can show this message.

His plan's usage limits apply as well. Making or changing a widget counts toward them, and so does each answer a widget gets from Claude. Claude can check a widget's actions for safety, and those checks count too. Past the plan's limit, these use his usage credits if they're on. Without credits, a widget that asks Claude says "Usage limit reached."